**`roles/cloudkms.viewer` alongside Encrypter/Decrypter**

`roles/cloudkms.viewer`, shown in the Google Cloud console as Cloud KMS Viewer, is the second of two roles that Anthropic's service account needs on a Cloud KMS key for Claude's customer-managed encryption keys (CMEK). The first is Cloud KMS CryptoKey Encrypter/Decrypter (`roles/cloudkms.cryptoKeyEncrypterDecrypter`). In the console, Viewer is selected through **Add another role** before saving. Both roles are granted on the key, not on its key ring or project.